Code that plans to edit a memory later should keep the object it gets back at creation time. Updates in a Claude Managed Agents memory store (public beta, text files shared across sessions) are addressed by ID, and creation supplies one. This Python SDK example writes a preference, which fails with `409` if the path is already in use, and then revises it:

```python
mem = client.beta.memory_stores.memories.create(
    store.id,
    path="/preferences/formatting.md",
    content="Always use tabs, not spaces.",
)

client.beta.memory_stores.memories.update(
    mem.id,
    memory_store_id=store.id,
    content="Always use 2-space indentation.",
)
```

The link between the two calls is `mem.id`, taken from the result of `memories.create`.